**Customer-owned storage catch-up for organization webhooks**

Customer-owned storage events in organization webhooks (Claude API, beta) report that one of your buckets failed Anthropic's daily check or passed it again. To catch up on missed ones, list your buckets and read two fields on each bucket the daily check covers. If `status.healthy` is `false`, follow the procedure for responding to a storage event, which starts with telling your Anthropic account team at once. If `status.last_checked_at` is more than 2 days old, tell your account team as well.